`stop_reason: "tool_use"` in a Claude API response signals that Claude wants client tools run, meaning tools whose code executes in the application and not on Anthropic's servers. The response carries one or more `tool_use` blocks, each naming a tool and giving its arguments. Because there can be several blocks, the application should not stop after the first one. It runs every requested tool and formats each output as a `tool_result` block to send back.